**Isn't Claude limited to text in, text out?**

*I've always thought of Claude as something that reads what I type and writes back. Why would Computer Use change what I can build with it?*

Text-only interaction is one way to use Claude, but it isn't the limit. Computer Use is Anthropic's collection of tools that lets Claude interact with a full desktop computer environment, and it dramatically expands what's possible compared with exchanging text alone. The difference comes from where Claude can work: with these tools it operates in the desktop environment and navigates visual interfaces. That brings browsing the internet and using desktop applications within reach, along with other tasks that have to be done through a visual interface.